**A fixed sleep in a cutover script**

The cutover script for a hiking-trail guide app points its Claude workspace at the company's own bucket, sleeps for 60 seconds, and then routes users to that workspace.

Customer-owned storage in Enterprise Frontier Safeguards (EFS, in beta) needs a different gate, because Anthropic's servers don't all pick up the change at once:

1. Send only test requests with no sensitive data.
2. Confirm that new objects arrive under `slab/`.
3. Wait 10 more minutes, then send real traffic.

Until then, the workspace's Sealed Safety Data might go to Anthropic-managed storage. On Claude Platform there is one exception: for an existing Legacy Zero Data Retention (ZDR) workspace getting its first bucket, Anthropic retains no more data than on Legacy ZDR until the change takes effect. If another workspace already writes to the bucket, ask your Anthropic account team first.